**An unchanged timestamp can hide a new version**

A sync job that skips Claude Enterprise plugins with an unchanged timestamp can overlook a version held for its content scan, since storing it might leave the plugin's `updated_at` as it was (Java and PHP: `updatedAt`; C# and Go: `UpdatedAt`). The plugin's scan field is no help, because `content_scan` at that level (Java and PHP: `contentScan`; C# and Go: `ContentScan`) says nothing about the held version. The job should fetch the version itself, usually the newest, from the Plugins API with `GET /v1/organizations/plugins/{plugin_id}/versions/{version}`.